While listing what his company's encryption key protects, a developer at a ferry operator's booking assistant finds that the records of activity in the Claude Platform organization are outside it. He drafts a ticket calling this an oversight.

It is intentional. With customer-managed encryption keys (CMEK), three things are kept under Anthropic's key: the Activity Feed, audit logs, and telemetry network traffic such as OpenTelemetry. The purpose is to let a customer maintain compliance even if its own key can't be used. Because these records don't depend on the ferry operator's key, a problem with that key doesn't take them along.

He can close the ticket and mark those three items as encrypted with Anthropic's key. Passengers' message content, by contrast, is encrypted with the company's key.